**Q: I have to put together a rough budget for letting agents help customers through forms with Zoom co-browsing. Are there any ballpark figures for what it takes?**

A: The cost-benefit analysis in the partner-built Zoom plugin's Form Completion Assistant use case gives three estimates. For the Zoom SDK it estimates about $0.05 per assistance minute. For development it estimates 2–3 weeks of integration work. For agent training it estimates 4 hours per agent. In its ROI example, which assumes 1000 forms per month, it puts the SDK cost at roughly $500 per month. All of these are that guide's own estimates for co-browsing form assistance, where a support agent views and guides a customer's form in real time.